**If I close the stream and never come back, does the Managed Agents transcript get cleaned up on its own?**

No. Claude Managed Agents sessions are stateful resources, and a session's transcript persists until you delete it. If you want a transcript gone, deleting it is a step that you have to take.

On retention terms, the session event stream, which is in beta, is not eligible for Zero Data Retention (ZDR). The single exception is self-hosted Managed Agents under Legacy ZDR. Outside that case, don't count on ZDR for these sessions.